Omar builds plugins for his agency's engineers. He added a status line to one plugin's `settings.json`, uploaded the new version to Claude for Government, and met a prompt about running code that earlier uploads never showed.

That prompt is the Runs code confirmation. Release 2026.09.11.1 changed plugin uploads to ask for it when a plugin's `settings.json` sets anything other than its default agent or a `$schema` reference. A status line is one such extra setting.

Omar has two paths. If the plugin needs the status line, the uploader gives the Runs code confirmation during the upload. If it does not, he can trim `settings.json` to the default agent and the `$schema` reference, which do not trigger the confirmation under this rule.